**Timeline: Claude Code on the way to general availability**

Claude Code is Anthropic's agentic coding tool for the terminal. Its changelog lists changes by version number, and the releases around 1.0.0 show how capabilities and access grew together.

- **0.2.70.** Network commands such as `curl` became available for Claude to use, and Claude could run multiple web queries in parallel. Pressing ESC once began to interrupt Claude immediately in Auto-accept mode.
- **0.2.93.** Conversations could be picked up where they were left off with `claude --continue` and `claude --resume`. Claude also gained a Todo list to help it stay on track and be more organized.
- **0.2.96.** A Claude Max subscription became a way to use Claude Code.
- **0.2.100.** Database (db) storage became optional. Where db support is missing, `--continue` and `--resume` are disabled.
- **0.2.105.** Claude gained web search, and system and account status moved to `/status`.
- **1.0.0.** Claude Code became generally available. The same release introduced the Sonnet 4 and Opus 4 models.
- **1.0.1.** `DISABLE_INTERLEAVED_THINKING` was added so that users could opt out of interleaved thinking. Model references began to show provider-specific names: Sonnet 3.7 for Bedrock and Sonnet 4 for Console.
- **1.0.11.** Claude Pro subscribers could now use Claude Code as well, and the new `/upgrade` command made switching to Claude Max plans smoother.

The order of the two subscription entries is easy to reverse in memory. Max support arrived before general availability, in 0.2.96, while Pro support came after it, in 1.0.11.